A developer of a bookkeeping agent on the Claude API is about to pick a maximum number of steps by gut feeling. A round number seems tidy, but she doesn't know how many good runs it would cut short.

Any limit on a Claude task, whether on tokens, calls or seconds, should sit above what healthy tasks need. The recorded tasks show where that is. Before adopting a value, she counts how many recorded tasks it would have ended, and how many of those were answered right. Those correct answers are what the limit would have thrown away.

Next she checks the eval, because both kinds of limit have a price. A signal, a count the model sees such as a last-call message, creates pressure to finish that can cost quality. A stop, enforced outside the model, costs an answer whenever it fires.